Unusual activity can lead to an organization in Claude being paused even while a member's own account remains in good standing. The member learns about it at login, because the pause is noted when they sign in to their Claude account. If several of their organizations are on hold, each one is listed. The place where this list appears is the restricted account screen.